# Agenda for a security walkthrough of self-hosted Claude Managed Agents

Four topics deserve time when a team reviews a Claude Managed Agents server that it runs itself. Each ends in a decision.

**1. Scripts written by agents.** Dynamic workflows are a beta feature, and a new server has them turned on. The scripts of agents run inside the server. *Decide:* keep dynamic workflows on, or turn them off.

**2. URLs in messages.** The web and MCP settings of the server have no authority over images and documents sent by URL. With web tools switched off, the Claude API can still load such content from any site, and the URL can deliver data to the site it names. *Decide:* screen the URLs in messages from untrusted sources before they reach a session, or ask an organization admin to turn off images and PDFs by URL in the Claude Console. The admin must do so in the organization that owns the server's Developer API key, and the change reaches every application in that organization.

**3. Secrets after archiving.** Anyone used to the hosted service expects that archiving a vault or credential purges its secrets. On your server, a secret can survive in two ways. Deletion in your secret manager can fail, and AWS Secrets Manager and Azure Key Vault keep deleted secrets recoverable until the recovery period runs out. *Decide:* who confirms that a secret is gone.

**4. Caller identity at MCP servers.** Agent tokens are optional and available only on a self-hosted server. They are short-lived and signed, and they accompany an agent's MCP calls so that the receiving side can verify the calling agent. *Decide:* whether any receiver needs that proof.